**Worked example: one intent.md in, another intent.md out**

This example follows a product team that works at the AI-native end of the software development lifecycle (SDLC), as Claude Academy's AI-native SDLC playbook describes it. The team's users find the search feature frustrating.

**Plan.** Claude goes straight to the sources, synthesizes the pain points about search and records them in intent.md. The product manager can read the file, and it is also machine actionable. A traditional team would have convened a committee, refined requirements through workshops and sign-offs, and typed up the result manually.

**Design.** The team holds a single working session with an agent, in which requirements and design are handled together. Its standards are encoded as skills, which guide the session, and versioning happens in Git. The traditional handoff, in which analysts write a spec and designers parse it, does not occur.

**Maintain.** After the Build, Test and Deploy stages, the new search feature is live, and agents monitor the deployment. In a traditional SDLC, people would be watching production for bugs. Later, one of the team's control bands, the limits within which the deployment is expected to stay, is breached. The breach is diagnosed and written back into the loop as a new intent.md.

The file type that opened the work in Plan is therefore also the output of Maintain. Throughout the loop, the people on the team stay accountable for each decision that takes judgment, such as whether the new intent.md describes a problem worth solving now.